A math-tutoring app stores every block that the Claude API returns, and its validator insists that each `thinking` block has a signature. After the team let long answers pause and continue, the validator began flagging some responses as corrupt.

The responses are fine. With Resumable Messages enabled (beta, header `resumption-2026-10-08`), a request can pause before Claude finishes its turn, and a `thinking` block may be incomplete at that point. An incomplete `thinking` block carries no signature. The signature is delivered when the block completes.

The team should change the validator so that it requires a signature only on completed `thinking` blocks. For a paused turn, the app resumes with the resumption token and expects the signature once the block has finished.